**Q: Compiler says `AudioType` and `time_t` are undefined, inside Zoom's own Linux SDK headers. Fix?**

A: Include order is the thing to look at. Some Zoom Meeting SDK for Linux headers don't include their own dependencies, according to the Linux Meeting SDK guide in the Zoom plugin for Claude. For undefined type errors like these two, the guide suggests trying three things:

1. Add standard library includes such as `<ctime>` and `<cstdint>` before the SDK headers.
2. Include related SDK headers in dependency order.
3. Check which header defines the missing type.

```cpp
#include <ctime>
#include <cstdint>
#include "zoom_sdk.h"
```

The guide presents these as general patterns, and specific methods and types may vary by SDK version.